Interactive StoreConnect storefronts can use Liquid components that reload, which raises several topics: the reload events of the `{% component %}` tag, state held with `{% context %}` that is still there after a reload, and rendering that is lazy or deferred. The StoreConnect Agent Skills plugin in the Claude marketplace gathers these subjects in one skill, named `storeconnect-components`.